**How to run and read the tests of Claude Code's agents-md mod**

The agents-md mod is a plugin built into Claude Code that loads `AGENTS.md` files as project instructions. Its source is published under `mods/agents-md` in the `anthropics/claude-code` repository.

**Step 1: run the tests.**

    claude plugin test mods/agents-md

**Step 2: know the scope.** The file `tests/register.test.ts` covers the default mode, `claude-md-or-agents-md`. In that mode a project with no instruction files of its own gets its `AGENTS.md` files instead, and a project with a `CLAUDE.md` stays with the engine.

**Step 3: match each case to the behaviour it checks.** Three cases deal with loading:

- *Only `AGENTS.md` is present.* The file arrives as a project instruction file. One debug-log line names it, and the transcript shows nothing.
- *The project has its own `CLAUDE.md`.* The plugin leaves the project to the engine and does not perform a walk, meaning it does not search the directories for `AGENTS.md`.
- *The walk fails.* The context remains exactly as it was handed to the plugin.

The remaining checks concern the session start and `$.telemetry`, the noun that the separate telemetry plugin supplies for recording analytics rows:

- *A test seats a provider for that noun.* The start hands `$.telemetry` the mode row (`agents_md_mode`) and nothing else.
- *No provider is seated.* The start goes on untouched.